**Q: Someone told me Garner Health gave Claude Code to the whole company, not only the engineers. Did I hear that correctly?**

You did. Garner Health, a healthcare technology company, rolled out Claude Code in February to all 550 employees across every function, as Anthropic reported in its August 7, 2026 article "Running auto mode in production." The tool is wired into all of Garner's core systems, including Salesforce, Zendesk and Snowflake. Garner also encourages employees to spend about two hours a week automating the most repeatable parts of their job.